**The 1Password connector for Claude Duet**

The 1Password connector is a listing in the Claude marketplace, summarized there as "Sign in to sites with your saved logins." It links the 1Password password manager to Claude Duet so that a person can hand off tasks that need a login without sharing passwords. For now it is available only in Claude Duet.

The problem it addresses is the sign-in page. When a delegated task arrives at a site that requires a login, Claude Duet can ask 1Password for one and then continue the task. This does not work everywhere, because some sites aren't supported.

Two design points determine where the password lives and who sees it. The first concerns visibility. According to the marketplace listing, 1Password fills the login directly into the page, so Claude Duet can't see the password. Claude Duet makes the request, and 1Password does the filling.

The second concerns storage. The connector draws on logins that the user has already saved in 1Password. A password is added, updated or edited once, in 1Password, and there is no additional copy to maintain in Claude Duet. Someone who changes a password in 1Password therefore has no second entry inside Claude Duet to bring up to date.